180 days and 24 hours are the two numbers to remember when pulling an organization's events out of the Enterprise Admin Console as a zipped CSV file. The first is how far back the selected dates can reach; the second is how long the emailed download link works before it expires. An Owner who requests the file on Monday morning and opens the email on Wednesday finds an expired link. Both limits apply to the audit log export started with **Export logs** under **Desktop 3P > Telemetry & updates**.